Three new developers start Monday at an online retailer, and their engineering manager is revising the first-week checklist. The product also has two long-lived branches that follow very different coding patterns. What should newcomers read, and how should the team's AI coding setup handle the split?

Anthropic's article "How to scale agentic coding across your engineering organization" addresses both questions through CLAUDE.md, the file that documents a repository's conventions, environment setup and project-specific behaviors. First, reviewing the project's CLAUDE.md should be an item on the developer onboarding checklist. The aim is that new team members understand the codebase and also how to use Claude Code within that context.

Second, when patterns differ significantly across a project's branches, the article suggests maintaining branch-specific CLAUDE.md content that reflects each context. The manager would add the reading to the checklist and keep separate content for each of the two branches.